Saying that an application "runs Claude on AWS" does not identify which SDK client it needs, because AWS customers have three separately documented options. A project on the `bedrock-runtime` route of Amazon Bedrock needs the `AnthropicBedrock` client. One that targets Claude in Amazon Bedrock is written with `AnthropicBedrockMantle`. The third option, Claude Platform on AWS, is served by `AnthropicAWS`. A developer should settle the route first and then pick the client that matches it.